Any `OutputStream` can receive a file downloaded from the Claude API, so a helper method can let its caller decide where the bytes go. With the Anthropic Java SDK, the download arrives as a binary `com.anthropic.core.http.HttpResponse`, which the helper opens in try-with-resources. A caller that wants a file on disk passes `Files.newOutputStream(Paths.get(path))`. The line that moves the content is `response.body().transferTo(...)`.

```java
static void fetch(AnthropicClient client, String fileId, OutputStream out) {
    try (HttpResponse response = client.files().download(fileId)) {
        response.body().transferTo(out);
    } catch (Exception e) {
        throw new RuntimeException(e);
    }
}
```